An A/B test of the flows that lead new users to a product's core value should be judged by its effect on retention and not only by how many users activate, says the metrics-review skill in Anthropic's knowledge-work-plugins repository. The skill pairs that advice with designing onboarding to steer users toward the value moment, timing how long they take to get there (faster being almost always better), and recording the rate for each signup cohort. Together these form its guidance on using the activation metric.